**Questions and answers on the Illinois bands in Claude for Law School Clinics**

Plausibility bands are typical deadline ranges used by the `/legal-clinic:deadlines` skill in this plugin from Anthropic's claude-for-legal repository. In the Illinois file, every state row is a `[FILL IN]` template for the supervisor to complete, so the Illinois numbers below are unverified hints.

*Which Illinois deadlines have rows?*
The template covers a complaint answer, an eviction response, nonpayment and lease-breach notices, Chicago RLTO security-deposit return, a small claims answer, a civil notice of appeal, three limitations periods, and an Illinois Human Rights Act lawsuit following an IDHR right-to-sue.

*What does it suggest for tenants and landlords?*
It hints at a 5-day nonpayment notice (735 ILCS 5/9-209) and a 10-day lease-breach notice (735 ILCS 5/9-210). The eviction response is described as short, often days rather than weeks (735 ILCS 5/9-106.1 and local rule). Deposit return is hinted at 45 days after termination under the city-specific Chicago RLTO § 5-12-080.

*How long are the suggested limitations periods?*
Oral contract claims are hinted at about 5 years (735 ILCS 5/13-205), written contract claims at about 10 years (735 ILCS 5/13-206), and personal injury claims at about 2 years (735 ILCS 5/13-202).

*When are an answer and an appeal typically due?*
The hints place both at roughly 30 days. The answer runs from service (735 ILCS 5/2-602), and the civil notice of appeal runs from final judgment (Illinois Supreme Court Rule 303(a)).

*Does the file address asylum?*
Its federal table does. The one-year filing rule appears as about one year from the most recent entry, citing 8 USC § 1158(a)(2)(B), and the row warns that exceptions exist.